**Seeing which email domain was verified**

To learn which email domain was verified for an organization, look in the Claude Compliance API activity feed for the record that marks a domain as verified and read its `domain` value, such as "example.com". A consumer has to allow for that value being missing or null, because the field is declared optional and nullable. The record is the `OrgDomainVerified` object, and its activity type is `org_domain_verified`, which can be passed as a filter:

```
GET /v1/compliance/activities?activity_types[]=org_domain_verified
```